A board member keeps hearing that a growing software company must choose between better margins and spending on new products, and she asks whether AI changes that trade-off. Wain Kellum, CEO of Canto, argued that it can. Speaking in Anthropic's "Voice of the CEO" interview about Canto's agents on Claude, he noted that every company he had been part of needed to become more profitable as it scaled, and that most had managed it over the decades. What he saw as new was the ceiling. In his words, what is possible now, "especially as agents get smarter and more autonomous, is reaching a level of profitability at scale that didn't seem realistic before, while still investing heavily in product innovation." This is Kellum's argument about what companies can reach, made while Canto was midstream in its own effort.